**Refactoring note: four pieces of client code a Claude Managed Agents session does not need**

Our Python client for Claude Managed Agents (beta) runs a coordinator with subagents and an advisor, the model the primary thread consults mid-turn. Four parts of it duplicate work the platform already does, and this change deletes them.

**The per-subagent approval listeners.** We opened a stream for every subagent thread so that no paused tool call would be missed. The session stream is enough. A subagent's call that pauses for approval, under `always_ask` or under `auto` with no determination, is cross-posted to the primary thread. A call waiting for a custom tool result is cross-posted too. Each carries `session_thread_id` to show its origin. One exception: a call the server denies under `auto` is not cross-posted and appears only on the subagent's own thread stream, where the subagent keeps running.

**The map from call to thread.** It existed so that replies could name their thread. The server routes on `tool_use_id` in `user.tool_confirmation` and on `custom_tool_use_id` in `user.custom_tool_result`, and the thread id is not sent back.

**The slot reserved for the advisor.** Our planner capped fan-out at 24 to leave room under the 25-child-thread limit. Advisor threads are exempt from that limit. They do appear in the thread list, with `parent_thread_id` set to the primary thread, so our counter now skips entries whose `agent` is `{"type": "advisor", "model": ...}`.

**The advisor cache option.** A config key was meant to turn on prompt caching for the advisor. The `advisor` member accepts only `type` and `model`, and advisor-side caching happens automatically with no setting.